**Q: A friend told me the GetYourGuide plugin in the Claude marketplace covers guided tours in Dubai and Berlin, not only the obvious places like Paris. Did she have that right?**

She did. GetYourGuide's Claude marketplace listing advertises expert-guided tours and names four cities as examples: Paris, Dubai, New York and Berlin. It follows them with "and beyond", so the four are illustrations and the listing does not limit its tours to them. GetYourGuide also says these tours come with "insider access and flexible booking options". Those are the company's advertised claims, and the listing doesn't spell out what the access or the booking flexibility consists of.